Three tools, named `build_model`, `get_docs` and `save_model`, make up the tool list of one Claude marketplace entry. The entry describes a connector that lets a user describe something to build and receive 3D models from Claude to open in SketchUp. Those tools are provided by the SketchUp connector for Claude, listed under the name Trimble SketchUp.